**To test scope limits on a grant, can I just make up a scope name like `nonsense:write` and watch it get rejected?**

No, the test calls for a scope that exists. For a workload authorization grant (beta) in self-hosted Claude Managed Agents, use the allowed agent and a test vault whose `wag` credential adds only one thing: an existing scope that the agent can't have. Start a session, ask for an MCP tool, and find the session ID in your servers' logs.

The expected result is `cause` `grant_refused` with `answer` `invalid_scope`. Without that log result, the test passes only if the authorization server's administrator confirms that they issued the token without that scope.